**Confirm, run the tool, send the result: that's my whole approval flow for custom tools in Claude Managed Agents. Is there a hole in it?**

There is one. While a person is deciding on a call, an interrupt can close that call. If the person then approves, your `user.tool_confirmation` still returns HTTP 200, so the response gives no hint that the call is already closed. A client that goes straight from confirming to executing the tool and sending its `user.custom_tool_result` will run the closed call anyway.

For a client that real users depend on, wait until the server echoes your `allow` on the event stream before running the tool. A confirmation for a closed call gets no echo.